A math homework helper on the Claude API scores poorly in its eval, yet the failed rows look correct. The expected answer is `4` and the output is `4.0`. Elsewhere the right value arrives inside the sentence "The answer is 4."

The grader, the function that scores each output, is overly rigid. Exact-match and substring graders commonly trip over surface differences:

- whitespace and casing
- `4` versus `4.0`
- markdown fences
- units
- thousands separators
- a sentence wrapped around the answer

There are two remedies. One is to normalise both sides, applying the same cleanup to the expected answer and to the model's output before comparing them. The other is to accept a small set of equivalent forms for each case. Either way, the homework helper's score then tracks whether the math is right.